Halfway through writing a reusable instruction template for his Python Model Context Protocol (MCP) server, Kofi has the text in a string but doesn't know how to package it or what return type to write on the function.

Such templates are MCP prompts, and their message types come from one import:

```python
from mcp.server.fastmcp.prompts import base
```

The `base` module supplies two names that Kofi needs. `base.Message` goes in the return annotation, since a prompt function returns `list[base.Message]`. `base.UserMessage` wraps his text as a message from the user:

```python
return [
    base.UserMessage(prompt)
]
```

In this snippet, `prompt` is the variable that holds his instruction string. The list that the function returns is what gets sent directly to Claude when a client uses the prompt.